**Q: What are my options for actually using QuickDesign with Claude? Is it just a command-line thing?**

QuickDesign has two ways into one backend. The first is the CLI path, which is the `quickdesign` binary installed on your own machine. It works in Claude Code, Claude Desktop, terminals and scripts. The second is the MCP path, a Remote HTTP MCP (Model Context Protocol) server hosted at this address:

```
https://app.quickdesign.io/api/mcp
```

That server works in claude.ai on the web, in Claude Desktop's connector UI and in any other MCP-aware client. It needs no local binary, so nothing has to be installed on your computer to use it. Both paths are described in the quickdesign skill in the anthropics/claude-plugins-community repository.